Two engineers at a theater box office disagree about their seat-finding assistant. One cites general advice from a Claude documentation page. The other is following a specific method for cutting latency on the Claude API, and for this workload it points the opposite way. Each insists that their authority outranks the other's.

Neither wins by rank. When a page's general advice and a latency method point in different directions, the conflict is stated openly and an eval on the workload settles it. An eval here is a set of representative patron requests against which answers are checked.

The engineers note the disagreement, build both versions and run each on the eval while timing it. Measuring is needed because the seconds gained depend on the model, the workload, traffic load, time of day and the network.